To retrieve a Zoom meeting's summary, recording references, linked docs or other related assets through Zoom's MCP (Model Context Protocol) tools, two calls are made in order. A `search_meetings` call locates the meeting, and a `get_meeting_assets` call follows with the meeting ID or UUID passed as `meetingId`:

```text
Step 1:
search_meetings
  q: "product roadmap"
  from: "2026-03-01"
  to: "2026-03-06"

Step 2:
get_meeting_assets
  meetingId: "MEETING_ID_OR_UUID"
```

The partner-built Zoom plugin in Anthropic's knowledge-work-plugins repository treats this as its main MCP pattern for such retrieval. Its zoom-mcp skill names the sequence "Search Then Inspect Assets".